**I put a compaction entry in `context_management`. The SDK tool runner adds whatever beta it needs, right?**

Not this one. For compaction at a token threshold, you must create the tool runner (itself in beta) with the `compact-2026-01-12` beta, because the runner doesn't add it. The other half of the setup is an entry of type `compact_20260112` in the `edits` array of the runner's `context_management` request parameter:

```json
{"edits": [{"type": "compact_20260112"}]}
```

With both in place, the Claude API summarizes the conversation when it reaches a token threshold that you can set. The runner automatically sends that summary back on its later requests, so the task can continue beyond the context window. While this entry is present, the runner can't compact on demand.